**Endpoint, model and state: three things Legacy ZDR looks at**

Legacy zero data retention (Legacy ZDR) is an arrangement for the Claude API under which Anthropic does not store prompts or responses at rest after the API response is returned, except where needed to comply with law or combat misuse. Whether a workload falls under it depends on more than the organization that sends it.

The first factor is the feature. The arrangement applies to the Claude Messages and Token Counting APIs, and within them only to features that Anthropic's feature eligibility table lists as eligible. Code execution travels through `/v1/messages`, yet it is marked "No" and is therefore excluded.

The second factor is the model. Covered Models is Anthropic's term for models that require 30-day data retention unless the organization qualifies to use them with zero data retention. Each of these models has its own Legacy ZDR rule, so holding the arrangement does not settle the question for them.

The third factor is state. Claude Managed Agents is a stateful resource whose session transcripts persist until you delete them, which places it outside Legacy ZDR. Self-hosted Claude Managed Agents is the exception, because you store the transcripts yourself.

One category stays outside even when all three factors are favorable. Flagged content and legal holds are governed by retention that applies regardless of arrangement.

HIPAA readiness, the arrangement for protected health information (PHI), rests on a different principle. It does not require immediate deletion. It applies a broader set of privacy and security safeguards than ZDR: encryption, access controls, and audit logging that protect PHI throughout its lifecycle.